Battlecards built by Claude, the competitor reference cards that sales teams use, need a fact check before they are shared. Claude excels at identifying patterns in deal notes and at synthesizing information across competitors. Specific details are a different matter: competitor pricing, feature launch dates and customer names in a battlecard should always be double-checked. Instructing Claude to include citations and reference links makes that verification easy.